Collecting the most diamonds in Minecraft is the goal of a 45-minute workshop that teaches Claude Managed Agents by hand. Token use breaks ties, with the lower count winning, and the score that matters is a player's best single run. Players steer through configuration: they choose a model, a system prompt, skills and MCP tools, and Anthropic's cloud executes the agent against a local bot over MCP. This workshop is Agent Battle, found in the anthropics/cwc-workshops repository on GitHub. It is an unmaintained demo and has no status as an official Minecraft event.